**Q: So a live transcription bot on Zoom's Linux Meeting SDK only has to subscribe to audio and forward it to a speech-to-text service? No video needed?**

Correct, going by the transcription bot architecture in the Zoom plugin's `meeting-sdk/linux` skill, which subscribes to audio alone. The pipeline has five stages. The bot joins the meeting, then calls `StartRawRecording`, the call that opens access to raw media in the Zoom Meeting SDK for Linux. It subscribes to audio, streams that audio to AssemblyAI or Whisper, and generates a real-time transcript. Keep the order in mind, because the audio subscription is available only once raw recording has been started.